Seeing who collaborates on a Zoom clip and removing a collaborator from it are handled by one path in the Zoom Clips API, with the HTTP method deciding the action:

```
GET    /clips/{clipId}/collaborators   # GetClipCollaborators
DELETE /clips/{clipId}/collaborators   # DeleteCollaborator
```

The Clips reference of the partner-built Zoom plugin for Claude summarizes the first as "Get collaborators of a clip" and the second as "Remove the collaborator from a clip". Their operation IDs are `GetClipCollaborators` and `DeleteCollaborator`.